Rania Abdullah manages a mobile engineering group and is an Owner on her company's Team plan. Three months after rolling out Claude Code, she has been polling developers in standups to learn whether the tool's code proposals are any good, and the answers are vague.

Claude Code usage analytics gives her a number instead. The suggestion accept rate is the percentage of Claude Code suggestions that her team accepts, and reviewing it shows whether teams find those suggestions valuable. On a Team plan, Owners and Primary Owners can see it. Rania clicks her initials or name in the lower left corner, opens Analytics > Claude Code at claude.ai/analytics/claude-code, and selects the Usage tab. That tab refreshes daily, and its metrics cover the current calendar month, resetting when each new month begins.